An embedded systems programmer, new to video, has to reserve memory for frames he will push into a Zoom session from Windows, and he does not know how large each buffer should be.

The Zoom Video SDK takes YUV420 (I420) frames, which have three planes. The Y plane carries brightness and holds width × height bytes. The U and V planes carry color, and each is half the width and half the height, which makes each one a quarter of the Y plane's size. The "Send Raw Video" example in the Zoom plugin of Anthropic's knowledge-work-plugins repository allocates three separate buffers this way:

```cpp
size_t ySize = m_width * m_height;
size_t uvSize = ySize / 4;

char* yBuffer = new char[ySize];
char* uBuffer = new char[uvSize];
char* vBuffer = new char[uvSize];
```

At 1280x720, that gives 921,600 bytes for Y and 230,400 bytes each for U and V.